Two items belong in a request for help with Claude in Amazon Bedrock: the `request-id` from any failed API responses and your AWS account ID. Send them to your AWS account team or to AWS Support. For the separate question of how data is handled on the `bedrock-mantle` endpoint, the governing service is Amazon Bedrock, and AWS describes the details under the title "Data protection in Amazon Bedrock".